Wrong tags are spreading across a stock photo library: an agent is labeling every dog as a fox. The developer revokes the tagging service's Google Cloud access, refreshes the page, and sees the count still climbing.

This is expected for Claude Managed Agents (beta) on Claude Models on Google Cloud (Anthropic managed). A session that is running carries on after Google Cloud access is revoked. What halts it is the `user.interrupt` event, sent to the session by itself. The model response stops immediately, although a tool call in progress can complete first, so one more batch of tags may land. The session then goes `idle`, unless a workflow run keeps it `running`, and it resumes on the next message.

Two limits apply. An interrupt ends no workflow run, and it does not undo what the agent already did or sent, so the mislabeled photos still need correcting.